Developers at a fintech startup complained that Claude in Auto mode had begun stopping to ask about routine actions it used to carry out. Their administrator had earlier written a short custom list of permitted actions.

That list is the `allow` list under `autoMode` in Claude Code's `managed-settings.json`. In third-party (3P) deployments, Claude Desktop v4.16336.0 (2026-11-03) changed how these lists apply in local Code sessions and Cowork tasks. An `allow` list without `"$defaults"` replaces the built-in exceptions. A `soft_deny` or `environment` list without it adds to the built-in rules. Auto mode may therefore ask or block more.

Because his `allow` list lacked the entry, it had displaced the built-in exceptions. Including `"$defaults"` in the list alongside his own entries avoids that replacement.